Overlapping changes in the Claude Tag API, meaning two callers editing the same setting or the same Bundle's instructions, resolve in one of two ways. If the other change happens while your request runs, your request can return a `409` conflict error. If the changes come one after the other, the last write wins. No request takes a precondition, so your write replaces any change made since your read. The API is a beta for Claude Enterprise organizations only.